Before handing a stalled job to a colleague, a developer at a podcast-ad marketplace sends a stop command, gets no error, and then waits for the command to appear in the job's history. It never does.

The job is a Claude Managed Agents session with all of its threads paused at the budget cap (`stop_reason: budget_reached`). In that state a `user.interrupt` is accepted and ignored: it changes nothing and does not appear in the event list. Reading events back with the Python SDK confirms the absence:

```python
events = client.beta.sessions.events.list(session.id)
```

Code that polls this list for the interrupt would never find it, so it should check the stop reason first and skip the interrupt. The session stays paused with its history and sandbox preserved, and continues only when the budget is raised or removed.